In the StockPilot workshop from Anthropic, the `supplier-selection` skill begins its method by assembling the candidate suppliers for a SKU, the identifier of one product. First, Claude is to read `/mnt/user/data/supplier_catalog.csv` and keep only the rows for that SKU, which yields `supplier_id`, `unit_price` and `min_order_qty` for each candidate. Next, it joins those rows with `/mnt/user/data/suppliers.csv` on `supplier_id`, adding `lead_time_days` and `reliability`.